A new event `name` is the recommended vehicle for a breaking schema change in the Model Context Protocol (MCP) Events extension. SEP-3415 (created 2026-10-05, for protocol revision `2026-07-28` and later) says an incompatible `inputSchema` or `payloadSchema` SHOULD be published under a fresh name instead of altering the existing type. The server offers old and new together for a migration period and removes the old name once that period is over.